**Q: Mechanically, what gets reused between advisor calls when `caching` is on?**

The whole previous prompt is reused. In the Messages API's advisor tool (beta), the advisor model's prompt on call N is its prompt from call N-1 with one more segment appended, which makes the prefix stable. When `caching` is set on the tool definition, every advisor call writes a cache entry. The next call reads up to that point and pays only for the delta.

You can see this in `usage.iterations`. On the second and later entries with `type: "advisor_message"`, `cache_read_input_tokens` becomes non-zero. The first call in a conversation has no earlier advisor entry to read.